Minimal payloads are part of the security model of MCP Events, the Beta extension that lets Model Context Protocol clients subscribe to upstream events. The guidance applies to servers. A server should include enough data in an event for the client to identify and triage it, such as a sender, a subject and an ID. The full content stays out of the event, and the client fetches it with tools.